**Decision guide: what to give Claude before it writes a contract review standards guide**

A standards guide is a reference document that records how a firm reviews contracts. It goes into the knowledge of a Project in Claude so that Claude can consult it during reviews. Four questions determine whether the inputs are ready.

**Which process should come first?** Choose the one with the best documentation. A thorough playbook and up-to-date templates lead to a stronger guide. If the standards exist only as informal tribal knowledge, consider formalizing them first and then having Claude systematize them.

**Is the required material on hand?** Three items form the minimum:

- a review playbook or set of guidelines
- a standard template showing the preferred language
- any lists of prohibited or flagged terms

Completeness matters beyond that minimum, because Claude captures a firm's standards more accurately when the reference materials are more complete.

**Are there finished reviews to share?** Sample redlines and completed review comments are optional. Include them when they exist, since they help Claude learn how the team phrases its comments and how it calibrates severity.

**Where do the documents live?** Uploading files works on its own, and connecting storage is optional.

| Location of the documents | What to do |
|---|---|
| Local files | Upload them to Claude |
| Shared drives in Google Drive | Enable the Google Drive integration, and Claude can pull playbooks, templates and term lists directly |
| Microsoft 365, Notion or Box | Connect the account |
| Another storage system | Use another connector to reach the documentation |